**Worked example: getting risk detection email working after an agent is paused**

Priya isn't an administrator on her company's self-hosted Managed Agents server. One morning she finds that risk detection, the feature that checks agent sessions for risk, has paused her agent. She can't resume it herself, because an agent paused by risk detection or by an administrator can be resumed only by an administrator. She asks Tom, an administrator, who opens the agent's page and clicks **Resume**. Had **Resume** been missing from the page, Tom would have checked whether risk detection was off on the server.

Tom then notices that no risk detection email has been arriving. Settings errors are written to the server log, and `check-mail` shows the mail ones, so he uses both. He restarts the server after each fix.

First comes `i/o timeout`. As he would for `connection refused` or `lookup`, he inspects `mail.host` and `mail.port` and checks that the server reaches them directly. The host is wrong, so he corrects it.

Next is `the certificate is not valid for the configured host`. He had typed `relay.example.com`, but the certificate lists `smtp.example.com`. He puts the certificate's name in `mail.host`.

The third message is `the server answered 535`. Either `mail.username` or the password needs fixing, and the password turns out to be out of date.

Last, he adds `console.url` so that emails link to the console. His first value, `https://cma.example.com/home`, gives `console.url carries a path`. He trims it to `https://cma.example.com`, since only scheme, host, and port are allowed. An `http` value would have logged `console.url is not an https URL`.